Whatever the session's agent is equipped with, meaning its tools, credentials and permission policies, also applies to certain other agents in self-hosted Claude Managed Agents. These are the agents defined by a dynamic workflow script, the agent-written code behind a background workflow run (beta). They execute as threads within that session. Don't conclude from the script's own lack of access to credentials that its agents lack them too.